`user_ids` is an optional List of String argument on the Anthropic Terraform provider's `anthropic_effective_spend_limits` data source. It restricts the spend-limit report to the listed members, who are identified by tagged user IDs of the form `user_...`. The list can hold at most 100 entries. An empty `user_ids` list matches nothing, so it produces no rows.

```hcl
data "anthropic_effective_spend_limits" "selected" {
  user_ids = ["user_..."]
}
```